**Can a downloaded file go straight into `client.files.upload()` without a temp file?**

*TypeScript, `@anthropic-ai/sdk`. I fetch a file from another site, save it to disk, then upload it. The disk step feels wasteful.*

Skip it. A `Response` from the built-in `fetch` is a valid value for the `file` parameter in the Anthropic TypeScript SDK:

```typescript
import Anthropic from "@anthropic-ai/sdk";

const client = new Anthropic();

await client.files.upload({
  file: await fetch("https://somesite/file")
});
```

File upload parameters in this SDK take four forms. Besides the `fetch` `Response`, you can pass a `File`, an `fs.ReadStream`, or whatever the SDK's `toFile` helper returns. That helper is a named export next to the default one: `import Anthropic, { toFile } from "@anthropic-ai/sdk"`. A `Response` passed directly is sent with the content type it already has.